**Seven extras for a Claude cookbook notebook**

Seven kinds of section can be added to a Claude cookbook notebook without being required. An author may include Troubleshooting, Variations, or Performance Notes, may add How It Works or When to Use This, and may supply Limitations & Considerations or Further Reading. All seven fall under the heading "Optional Sections" in the cookbook-audit skill, whose file is `.claude/skills/cookbook-audit/SKILL.md` in the anthropics/claude-cookbooks repository on GitHub.